The location of a Zoom RTMS server can be read from the WebSocket address itself. In `wss://rtms-sjc1.zoom.us/...`, for example, the server is in San Jose, California, because the hostname contains `sjc`. Sydney, Australia appears as `syd`, Frankfurt, Germany as `fra`, Singapore as `sin`, and Washington DC as `iad`. The partner-built Zoom plugin calls these strings region codes and covers them under Server URL Geo-Routing in its RTMS guide.